**A plugin's `.mcp.json` for a stdio server**

`.mcp.json` at the root of a Claude Code plugin defines the Model Context Protocol (MCP) servers that the plugin bundles. A stdio server entry sits under `mcpServers`, keyed by the server name, with `command`, `args` and `env` fields. In this example the server is `database-tools`, and `${CLAUDE_PLUGIN_ROOT}` resolves to the plugin's installation directory:

```json
{
  "mcpServers": {
    "database-tools": {
      "command": "${CLAUDE_PLUGIN_ROOT}/servers/db-server",
      "args": ["--config", "${CLAUDE_PLUGIN_ROOT}/config.json"],
      "env": {
        "DB_URL": "${DB_URL}"
      }
    }
  }
}
```